For cleanup that spans a parent organization's whole set of organizations, the key's origin determines how far its Claude Compliance API deletes extend. Projects in the new projects experience can be removed anywhere under the parent by two groups of keys: most, but not all, older keys that work across all organizations, and keys created at admin.claude.com. Even with one of these, expect a possible 403 when an organization's compliance settings block the delete.